HTTP status 403 on a request for a Claude Tag Bundle's Plugins does not by itself identify the error, since four specific codes share that status. They are `organization_level_scoped_api_key_required`, `compliance_configuration_restricted`, `claude_tag_writes_not_enabled` and `api_key_scope_missing`. A client should also be ready for the general HTTP errors of the Claude API. This error set belongs to the beta route `GET /v1/organizations/claude_tag/bundles/{bundle_id}/plugins`, known as Get Bundle Plugins.